**Reusing work when the same content goes to Claude again and again**

An application that sends Claude the same long document or instructions on several requests would otherwise have that text processed from scratch each time. The Claude API can avoid the repetition by saving the work from the first request and letting subsequent requests read it back, lowering both their latency and their cost. If the content differs from one call to the next, there is nothing to reuse and no gain. The feature that provides this write-then-read behavior is called prompt caching.